UpHome Control is a plugin listed in the Claude plugin marketplace at claude.com/marketplace/plugins/uphome-control. With it, users ask Claude about the buildings, apartments and controllers that they manage in UpHome Admin. Two conditions come with the plugin. It is read-only, so it serves to answer questions about that data and does not change it. It is also meant for UpHome customers in the European Union.